**MCP version identifiers: the `YYYY-MM-DD` format**

A Model Context Protocol (MCP) version identifier is a string in the form `YYYY-MM-DD`, for example `2026-07-28`. The date inside the string marks the last day on which backwards incompatible changes were made to the protocol. It is not the date of the latest edit of any kind, because updates that stay backwards compatible leave the identifier untouched.